For multi-segment video pipelines, the QuickDesign skill (anthropics/claude-plugins-community) has Claude pause at each segment's banana edit, meaning the Nano Banana image edit used as that segment's Seedance reference. The order is sequential: generate one edit, show it, get approval, render Seedance for that segment, and only then move on to the next segment's edit. Firing all banana edits in parallel and presenting several references at once is ruled out.